Admin and billing roles at the organization level tie a person to the workspaces of a Claude Platform organization. An organization admin automatically has Workspace Admin access to every workspace, and an organization billing member automatically has Workspace Billing access to every workspace. For as long as someone holds either of these organization roles, that person can't be removed from a workspace.